Jonas is building an internal admin page with a button labeled "replace secret" next to each destination that receives his company's event deliveries. He needs to know what identifies the destination in the request and how long the value can be, so that he can validate it.

In the Claude API, the call that regenerates an organization webhook endpoint's signing secret has a single path parameter, `webhook_endpoint_id`. It is a string containing the ID of the webhook endpoint, with a maximum length of 2048, and it sits in the URL:

```
POST /v1/organizations/webhooks/{webhook_endpoint_id}/regenerate_signing_secret
```

His button inserts that ID and sends the beta header `anthropic-beta: webhooks-2026-10-07`. A confirmation step is sensible, because the old secret stops working immediately. The beta feature must be turned on for his organization by Anthropic and is not offered to organizations with HIPAA readiness enabled.